A string like `req_018EeWyXxfu5pfWkrYcMdjWG` in an application log is a Claude API request ID, a unique label for a single request. Successful and failed responses alike carry one in the `request-id` header. When the response is an error, the identical value also appears in the body under `request_id`. Developers who contact support about a specific request should paste this ID into their message, since it speeds up the resolution.